**CMEK setup order on Claude Platform**

*Short version please: I have Organization Admin and our org has CMEK access. What do I do, in order?*

A customer-managed key (CMEK) is set up in two stages.

First, create the key in AWS KMS, Google Cloud KMS, or Azure Key Vault, and register it with Anthropic using the guide for that service.

Second, attach it, repeating these steps for every workspace that will use it:

1. Open the Data retention page in the Claude Console at platform.claude.com/data-controls/retention.
2. Pick the workspace at the top of the page.
3. Under **Encryption key**, select your key and save.

Check the selection before saving, because attaching is permanent. A workspace using customer-owned storage needs a storage destination connected to the organization first.